**Three tool groups compared: tickets, queues and users, and attachments in the RT (Request Tracker) plugin**

The Claude marketplace lists a plugin called RT (Request Tracker). It is an MCP server, a component that makes named tools available to Claude, and it uses the REST2 API to link Claude with a live RT (Request Tracker) instance. Three groups of its tools can be told apart by the object that each one deals with.

| Group | Tools |
|---|---|
| Searching and reading tickets | `search_tickets`, `get_ticket`, `get_ticket_history`, `get_transaction`, `get_ticketsql_grammar` |
| Queues and users | `get_queue`, `list_queues`, `get_queue_fields`, `lookup_user`, `get_current_user` |
| Attachments | `get_ticket_attachments`, `get_attachment`, `save_attachment` |

The ticket group shown here has five tools. One name begins with `search_`, and the other four begin with `get_`: `get_ticket`, `get_ticket_history`, `get_transaction` and `get_ticketsql_grammar`.

The group for queues and users also has five tools, split three to two. Queues are served by `get_queue`, `list_queues` and `get_queue_fields`, while users are served by `lookup_user` and `get_current_user`.

Attachments form the smallest of the three groups. Its members are `get_ticket_attachments`, `get_attachment` and `save_attachment`. The name `get_ticket_attachments` begins the same way as `get_ticket` and `get_ticket_history`, but it ends in the plural `attachments`, whereas `get_attachment` and `save_attachment` use the singular.